Some customers need a fresh linked workspace, with their traffic moved over, before they can get Enterprise Frontier Safeguards (EFS) on Claude Platform. A linked workspace is one tied to a single customer's user profile. Replacement is called for when the existing workspace can't have EFS turned on because it is on Legacy zero data retention, known as Legacy ZDR.